Token budgets carried over from Claude Haiku 4.5 need review on Claude Haiku 5.5. The newer tokenizer in Claude Haiku 5.5 counts the same text as more tokens, approximately 30 percent more with variation by content, so anything measured or budgeted in tokens shifts. Prompt token counts should be taken again. `max_tokens` values and cost estimates should be revisited. An existing `max_tokens` value is still valid on Claude Haiku 5.5, but thinking tokens count toward it as well.